**Change log commentary: one `url_sources` setting across three revisions of a Claude agent**

A data-analysis agent on the Claude Messages API combines web fetch with client-side tools (tools that the application executes).

**Revision 1: no `url_sources`.** This optional web fetch parameter has three keys: `user_input` for user messages, `client_tool_results` for client-side tool output, and `server_tool_results` for earlier web search or web fetch results. Each defaults to `{"type": "all"}`. The agent's `run_code` tool returned whatever Claude's code printed, so any address that Claude wrote into the code became fetchable. Client tool results count by default even when they echo Claude's text.

**Revision 2: exclude the code runner.**

```json
{
  "type": "web_fetch_20260318",
  "name": "web_fetch",
  "url_sources": {
    "client_tool_results": {
      "type": "except",
      "tools": [{ "type": "tool_reference", "name": "run_code" }]
    }
  }
}
```

Each `tool_reference` name has to match a tool in the request's `tools` array, and under this key it has to be a client tool. A request that carries this filter without a `run_code` tool fails with an error.

**Revision 3: a `run_sql` tool arrives.** Under `"except"`, a tool added later counts as a source; under `"only"`, it would not. The new tool quoted Claude's query in its error messages, which the filter on `run_code` did not cover. Because no client tool needed to supply links, the team excluded all of them:

```json
"url_sources": { "client_tool_results": { "type": "none" } }
```

The parameter works with `web_fetch_20250910`, `web_fetch_20260209`, `web_fetch_20260309`, and `web_fetch_20260318`, so none of these revisions depended on the newest tool version.